**Lifetimes in Claude Platform OAuth**

Four Claude Platform OAuth (beta) values have set lifetimes. The `request_uri` from the pushed authorization request (PAR) endpoint lasts 10 minutes and is single use. The authorization code lasts 5 minutes, also single use. An `access_token` lasts up to 1 hour. A `refresh_token` lasts up to 1 year from the code exchange, and refreshing doesn't extend that period. Where a response includes `expires_in` or `refresh_token_expires_in`, read the lifetime from that field instead.